**Q: Once Claude Tag gives Medallion a payer policy answer, does anything check it later?**

Yes, the outputs get checked downstream. Medallion automates provider credentialing, licensing, and payer enrollment, and its engineers ask Claude Tag, Anthropic's beta Slack teammate, about payer rules. According to Anthropic's September 14, 2026 article "How healthcare organizations use Claude Tag," Medallion's systems use these policies to take actions that are audited and validated on their own. This downstream check comes in addition to the oversight and corrections that in-house experts provide in the Slack channel. CTO Armaan Sarkar listed automated validation as one of three things that made Medallion comfortable rolling out Claude Tag.